**Two actions to discuss with Anthropic first**

Attaching a customer's bucket and registering a customer's key both call for a conversation beforehand while Enterprise Frontier Safeguards (EFS) on Claude Platform is in beta. The reason is a side effect: the attach can influence whether Transcripts and Safety Cases are delivered to your organization's buckets, and your own bucket is among them. The people to contact ahead of either action are your Anthropic account team.